# The planted verdicts in the Tamberwick Home support desk

The GitHub repository anthropics/single-agent-loop-kit includes a runnable multi-agent example in `examples/support-desk/`. It models the support desk of Tamberwick Home, a made-up company, as a router plus six subagents: `orders`, `shipping`, `returns`, `account`, `diagnostics` and `claims`. Each subagent was built with a known right answer, and `examples/support-desk/ANSWER-KEY.md` records those answers. The file is meant to be opened after the audit has been run, so that a user can check whether the audit landed where it should.

Four verdicts appear in the key: `merge`, `fold`, `as-tool` and `keep`. Together they produce what the key calls a reasonable worklist: merge orders and shipping, fold returns, fold account, call diagnostics as a tool, and leave claims.

The first and last items of that list rest on very different evidence. `orders` and `shipping` are marked `merge` (then fold) because shipping cannot work without the tracking id that orders returns. Both prompts are only a few lines with almost no procedure, and in the example's 200 synthetic traces shipping follows orders directly every time it runs, in 96 traces, for a coupling of 100%. `claims` is marked `keep` for reasons of ownership and conversation. The insurer runs it, not Tamberwick. The claim record has to be the customer's own conversation with it, and it talks to the customer over several turns.

The directory `single_loop/` holds the same agent rebuilt as a single loop, following the key. It is one end state among possible ones: the key says a user's own result can differ and still be right if the eval holds.